**Q: Claude in Chrome is stuck at a login and no secure form popped up in Claude Desktop. I'll just paste my password into the chat so it can continue, right?**

Don't type your password into the chat. The secure sign-in form, which Claude can show in Claude Desktop so that the browser fills in your password or one-time code, isn't available on every site. When it doesn't appear, sign in on the website yourself.

The form also depends on Claude Desktop being open on macOS or Windows, on the computer where Chrome is open. It works in chats and Claude Cowork tasks, and some organizations don't have it, including those with HIPAA enabled.